Claude Fable 5 and models like it are being built around longer-horizon work, better context management and dependable tool calling, Anthropic's July 8, 2026 article on Thomson Reuters said. For work that ultimately has to hold up in court, Joel Hron, the Thomson Reuters CTO, saw that as the frontier worth pushing on next. The article closed with the argument that professional AI must function in settings where being almost right is not good enough.